**Q: Our nightly job drives a Claude Managed Agents session with async tools from Python, and nobody is watching. How should it respond when a tool call asks for permission?**

Deny it. A tool-use event whose `evaluated_permission` is `ask` is answered with a `user.tool_confirmation` event, which carries the call's event ID in `tool_use_id` and a `result` of `"allow"` or `"deny"`. You write the function that decides, `approve()` here: it asks a person or applies your own rule, and it should deny when unattended. Treat an exception inside that function as a denial too, so a crash in the approval code still produces an answer.

```python
try:
    result = "allow" if approve(call) else "deny"
except Exception:
    result = "deny"
client.beta.sessions.events.send(session.id, events=[
    {"type": "user.tool_confirmation", "tool_use_id": call.id, "result": result}
])
```